**Why subnet egress rules don't protect a Claude Code runner's host identity**

An operator who has locked down egress at the subnet level may still leave Claude Code self-hosted sessions able to reach the host's identity, because metadata requests are link-local and those policies never intercept them. The fix is applied at the container. Options include denying `169.254.169.254` explicitly in the session container's network namespace, using GKE Workload Identity with metadata concealment, or using IMDSv2 with the hop limit set to one. Each serves to block the cloud metadata endpoint. Self-hosted environments are a Team and Enterprise public beta.